An approved plan does not run by itself in the Claude Agent SDK, because plan mode ends once the plan exists. Getting it executed starts with reading the saved plan; the Claude Cookbook's chief of staff notebook keeps these files at `chief_of_staff_agent/plans/plan_*.md`. After approval, the Python code makes two changes for the next query: it drops `permission_mode="plan"`, and it sends the query with `continue_conversation=True`.